To log who entered or left a Zoom meeting over the RTMS real-time media WebSocket, the partner-built Zoom plugin's sample bot reads the name from `message.data.user_name`:

```javascript
case 'participant_joined':
  console.log(`👋 ${message.data.user_name} joined`);
  break;
case 'participant_left':
  console.log(`👋 ${message.data.user_name} left`);
  break;
```

Spoken words arrive as text in `message.data.text`, and chat content sits in `message.data.message`. For audio, no single field is picked out; the entire `message.data` value goes to `processAudioChunk` for processing.